**Size limits on `parallel()`, `pipeline()`, and `agent()`**

`parallel()` and `pipeline()` in a Claude Code dynamic workflow script each accept at most 4,096 items per call. `pipeline()` runs one subagent per list item, and `parallel()` runs a set of agent tasks at once and waits for them all. Pass a longer list and the runtime rejects it with an error. Separately, `agent()`, which spawns a single subagent, can be called 1,000 times per run, a limit that prevents runaway loops.

```javascript
const audits = await pipeline(found.files, file =>
  agent(`Audit ${file} for missing authentication checks.`, { label: file }),
)
```

In this call, the list `found.files` must stay within 4,096 entries, and each `agent()` call counts toward the 1,000.